**Experienced user, edge-case question: our organization has a web fetch domain list in the Claude Console and my Managed Agent has its own. Which applies, and can a redirect get around them?**

Both apply, and redirects are checked. When the organization sets allowed or blocked domains for web fetch on the Console's Capabilities page, a URL requested through `web_fetch` in Claude Managed Agents (beta header `managed-agents-2026-04-01`) has to clear the organization's list and the agent's per-tool lists, which are the `allowed_domains` or `blocked_domains` in its toolset `configs`.

A redirect target faces the same test, so a permitted starting URL is not enough when it forwards to an excluded one. Exclusion by any one of the lists is sufficient: the `web_fetch` call returns an error result to the agent.